**Side by side: a research checklist and a form-filling checklist**

For particularly complex workflows, an Agent Skill can hand Claude a checklist to copy into its response and mark off as work advances. It is introduced with a line such as "Copy this checklist and track your progress", and it lets both Claude and the developer see how far a multistep job has come. The same device serves Skills with and without code.

A research synthesis Skill needs no scripts:

```
Research Progress:
- [ ] Step 1: Read all source documents
- [ ] Step 2: Identify key themes
- [ ] Step 3: Cross-reference claims
- [ ] Step 4: Create structured summary
- [ ] Step 5: Verify citations
```

A PDF form-filling Skill names its scripts:

```
Task Progress:
- [ ] Step 1: Analyze the form (run analyze_form.py)
- [ ] Step 2: Create field mapping (edit fields.json)
- [ ] Step 3: Validate mapping (run validate_fields.py)
- [ ] Step 4: Fill the form (run fill_form.py)
- [ ] Step 5: Verify output (run verify_output.py)
```

The step descriptions below each list differ. In the research Skill they are prose instructions about reading and comparing documents. In the PDF Skill they give exact commands: `python scripts/analyze_form.py input.pdf` saves the fields to `fields.json`, which is then edited. `python scripts/validate_fields.py fields.json` follows, and its errors must be fixed before `python scripts/fill_form.py input.pdf fields.json output.pdf` runs. The last command is `python scripts/verify_output.py output.pdf`.

Both workflows end in a check with a return path. Incomplete citations lead back to Step 3, cross-referencing claims. Failed PDF verification leads back to Step 2, the field mapping.